**I thought `DISABLE_PROMPT_CACHING_HAIKU` left the main chat alone in Claude Code. What happens if Haiku is my main model?**

On Claude Code v2.1.283 or later, it reaches the main conversation too. Setting `DISABLE_PROMPT_CACHING_HAIKU` to `1` targets the default Haiku model, which is the model the `haiku` alias resolves to. Prompt caching is disabled wherever that model runs, including your main conversation when that default Haiku is your main model.

Coverage of the main conversation requires v2.1.283 or later, so an older installation won't apply the variable there. To turn caching off regardless of which model handles a request, use `DISABLE_PROMPT_CACHING`, which applies to all models.